Placing a signature picture on a PDF in Anthropic's PDF Viewer plugin takes one annotation of type `image`, sent through the `interact` tool's `add_annotations` action. The example annotation has an id, a page, an `imageUrl` and `x` and `y` coordinates. Dimensions are optional, because an omitted width or height is detected from the image itself.

```json
{"action": "add_annotations", "annotations": [{"id": "sig1", "type": "image", "page": 3, "imageUrl": "/path/to/signature.png", "x": 400, "y": 700, "width": 150}]}
```

This pattern is the placement step of the `/pdf-viewer:sign` command.